**MCP tunnel releases: what to copy from the page**

MCP tunnel releases is the page to consult for four values before verifying a Claude Enterprise MCP tunnel release: the chart version and three digests, each starting with `sha256:`. The registry is the wrong place to get them, because older signed releases also pass the signature check. If the signing identity changes, the same page publishes the new value for cosign's `--certificate-identity-regexp` option.